When a developer needs the exact path of a Zoom Rooms endpoint, the Zoom plugin's `../examples/` folder is the wrong place to confirm it, because those examples exist to show orchestration patterns. Path names should come from the inventory built for endpoint discovery, whose methods and paths were generated from the Zoom API Hub `paths` object. In the partner-built Zoom plugin (anthropics/knowledge-work-plugins), that inventory is the rest-api skill's `references/rooms.md`.